**Q: I've created `hooks/register.js` for my first Claude Code mod and I'm staring at an empty file. What does Claude Code expect to find in it?**

It expects an exported function named `register`. A mod is a Claude Code plugin whose entry file, the hooks module, is JavaScript or TypeScript. When the mod loads, Claude Code calls `register` and hands it a function named `on`. Each call to `on` registers a hook, meaning an event handler, for the event you name:

```javascript
export function register(on) {
  on('tool.call', async ($, e, next) => {
    return next(e)
  })
}
```

That hook runs whenever Claude is about to use a tool, and it lets the tool proceed. Call `on` again for each additional hook. The `modules` key in `hooks/hooks.json` has to point to this file, as in `"modules": ["./register.js"]`. Use Claude Code v2.1.287 or later.